**Keeping Claude's review from meeting a GitHub branch rule**

GitHub can count an approving review from Claude toward a branch rule that requires one approval, which lets a pull request merge without human review. That review comes from Claude Approvals (public beta, Team and Enterprise plans), and a policy rule can prevent it. The rule belongs in an enforced root policy file, has no condition, covers every path, carries `nested: inherit`, and sets `claude: comments`. One exception remains: `nested: bypass` in a parent policy file can bypass the rule.